Access Transparency tells you whether Anthropic personnel accessed your data by recording that access, for everything the feature covers. One limit matters for Enterprise Frontier Safeguards (EFS, in beta): on Claude Platform, Access Transparency has no record for data in customer-owned storage, which is the bucket in your own cloud account. On Claude Platform on AWS, the feature turns on for one workspace at a time.